A developer writing an MCP client finds that some tool arguments cannot be copied cleanly into HTTP headers. One value starts with a space, and another is a city name with accented letters.

SEP-2243, the MCP proposal on HTTP header standardization for the Streamable HTTP transport (created 2026-02-04, now Final), chose sentinel wrapping for this case. Values with non-ASCII characters, leading or trailing whitespace, or control characters are Base64-encoded and written as `=?base64?{value}?=`. The wrapped value stays in the same `Mcp-Param-{Name}` header, which mirrors a tool parameter. The value `" eu"`, with its leading space, becomes:

```
Mcp-Param-Region: =?base64?IGV1?=
```

The prefix and suffix tell a reader that the value is encoded. SEP-2243 records the design as accepted and omits later protocol changes, so the developer confirms requirements in the current MCP specification.